`error.details.error_code` is the field to read when a Claude Messages API call returns HTTP 429 and the cause is unclear. The value `enforced_spend_limit_reached` means that the organization has hit the monthly spend cap of its usage tier. The relevant fields of the response body look like this:

```json
{
  "type": "error",
  "error": {
    "type": "rate_limit_error",
    "details": {
      "error_code": "enforced_spend_limit_reached"
    }
  }
}
```

A retry of such a request fails until access resumes, so a retry loop gains nothing by continuing.